# Self-test: true or false on self-hosted memory stores

Each statement concerns Claude Managed Agents (beta) sessions on a self-hosted environment, where your worker copies memory stores into directories under `/mnt/memory/` and syncs them with the store.

**1. An agent deletes a file from a `read_write` store's directory while another session updates that memory in the store. The memory ends up deleted.**
False. Both events happened since the previous sync, so the worker writes the store's version back into the sandbox at the next one. The agent's deletion is lost.

**2. Deleting a memory in a `read_write` store is final, even if a running agent has just modified its local file.**
False. At the next sync the worker builds the memory again from that file, reversing the deletion.

**3. A `bash` command alters a file in a `read_only` store's directory. The file may stay altered until the session is over.**
True. Only two things end the local change: a new version of that memory in the store, which the next sync writes over the file, or the worker finishing with the session and removing the directory.

**4. A read-only volume mounted at the store's path is a safe extra layer for a `read_only` store.**
False. The mount leaves a directory at that path, and the worker fails the work item whenever something already occupies it.

**5. Running the sandbox yourself always makes the session eligible for zero data retention (ZDR).**
False. Managed Agents is not eligible for ZDR, apart from self-hosted Managed Agents under Legacy ZDR. Sessions are stateful, and a transcript remains until you delete it.